**Q: Which TypeScript Agent SDK flags handle picking up the last chat, branching an old one, and rewinding file edits? Are any on by default?**

None are on by default. All three are booleans in the `Options` object for `query()` that default to `false`.

- `continue: true` continues the most recent conversation.
- `forkSession: true`, used when resuming with `resume`, forks to a new session ID instead of continuing the original session.
- `enableFileCheckpointing: true` enables file change tracking for rewinding.

To branch an earlier session whose ID you hold in `sessionId`:

```typescript
import { query } from "@anthropic-ai/claude-agent-sdk";

for await (const message of query({
  prompt: "Try a different approach",
  options: { resume: sessionId, forkSession: true },
})) {
  console.log(message);
}
```

The `forkSession` option is distinct from the standalone `forkSession()` function, which copies a transcript into a new session and returns `{ sessionId }`.